The Turquoise plugin for Claude, which gives access to Turquoise Health's healthcare pricing data, supports three kinds of work. A user can search across healthcare entities. A user can also explore how those entities relate to each other. The third kind of work is analysis of in-network rates across service categories. The plugin's Claude Marketplace listing names all three as things a user can do once Turquoise is connected to Claude.